# Annotated Python script: seed a Managed Agents session and print the seed

This script uses Claude Managed Agents, a beta feature (beta header `managed-agents-2026-04-01`). It assumes a Python SDK `client` and an `agent` and `environment` that were created earlier.

```python
seeded_session = client.beta.sessions.create(          # (1)
    agent=agent.id,
    environment_id=environment.id,
    initial_events=[                                   # (2)
        {
            "type": "user.message",
            "content": [
                {"type": "text", "text": "List the files in the working directory."}
            ],
        },
    ],
)

for event in client.beta.sessions.events.list(seeded_session.id):  # (3)
    if event.type == "user.message":                   # (4)
        for block in event.content:
            if block.type == "text":
                print(f"Seeded event: {block.text}")
```

1. Session calls live under `client.beta.sessions`. The beta is available on the Claude API, Claude Platform on AWS, Claude Models on Google Cloud (Anthropic managed) and Amazon Bedrock. For Amazon Bedrock, most standard session samples need changes and some parts don't apply, so check before reusing this one there.

2. A `user.message` has a `content` list of blocks, here a single `text` block. Because `initial_events` is non-empty, this one call also starts the agent loop, and the session begins in the `running` status. The alternative is to leave the list out and send the user event in a second request.

3. The loop reads from the event list because the create response doesn't echo `initial_events`. The seed is already stored at this point: validation, persistence in list order and assignment of a server-side ID all finish before `create` returns.

4. Two filters isolate the text. The first keeps events whose type is `user.message`, and the second keeps content blocks whose type is `text` before `block.text` is printed.